**Q: How is the work split between the agents in the Code Review Plugin?**

The `/code-review` command in Anthropic's Code Review Plugin launches 4 agents in parallel, and each reviews the pull request independently. Agents #1 and #2 audit the changes for compliance with CLAUDE.md, the guideline files kept in the repository. Agent #3 scans for obvious bugs, looking at the changes the pull request introduces rather than at pre-existing issues. Agent #4 analyzes git blame and history to find issues that depend on that context. Guideline compliance therefore gets two agents, while bug detection and historical context get one each.